**The `authorization_endpoint` request in MCP**

`authorization_endpoint` is the authorization server URL where a Model Context Protocol (MCP, version 2026-07-28) client opens a browser for user authorization over HTTP-based transports. The client needs a client ID that the authorization server accepts. The request includes a PKCE `code_challenge`, whose verifier follows in the token request, and the `resource` parameter (RFC 8707), set to the MCP server's URL. Line breaks below are only for readability.

```http
GET /authorize?response_type=code
    &client_id=https%3A%2F%2Fapp.example.com%2Foauth%2Fclient-metadata.json
    &redirect_uri=http%3A%2F%2F127.0.0.1%3A8090%2Fcallback
    &scope=mcp%3Atools
    &resource=https%3A%2F%2Fyour-server.com%2Fmcp
    &code_challenge=E9Melhoa2OwvFrEMTJguCHaoeK1t8URWbuGJSstw-cM
    &code_challenge_method=S256
    &state=af0ifjsldkj HTTP/1.1
Host: auth.your-server.com
```